An account manager for a speaking-practice app will talk a language school's director through payment setup over the phone, without seeing her screen. He needs to know what comes after what.

The app uses Linked billing, the Claude API beta feature through which a customer's Claude organization pays for an app's usage. Approval happens on `auth.claude.com` in this order:

1. **Select an organization:** she picks the Claude organization to link. Someone who belongs to only one Claude Platform organization skips this screen.
2. **How it works:** she reads how billing works and clicks **Continue**.
3. **Set a monthly spend limit:** she enters a cap or clicks **Continue without a limit** and confirms.
4. The last screen: she reviews what the app can do, including the cap, and clicks **Link and authorize**.

Each screen shows the app's name and a **Cancel** button.